A recap of recent funding rounds that fits on one slide, packed with information yet visually clean, is the goal behind the phrase "executive dashboard" as opposed to "wall of text." To get there, Claude first reads `/mnt/skills/public/pptx/SKILL.md` and `/mnt/skills/public/pptx/pptxgenjs.md`, and only afterwards generates the one-slide deck using `pptxgenjs`. These instructions make up Step 7, "Generate the One-Page PPTX," of funding-digest, a skill in S&P Global's partner-built plugin within the anthropics/financial-services repository.